**Pull request description: port the form reader to Claude Models on Google Cloud (Google managed)**

*Summary.* The form reader is a Python service that sends scanned forms to Claude through the Messages API and extracts their contents. It currently runs on the Claude API with URL image sources. This change targets Claude Models on Google Cloud (Google managed).

*What changed.*

1. Scans are now encoded before sending, because the Google managed offering accepts base64 image sources only, meaning the image data is embedded in the request body.

```python
import base64
from pathlib import Path

def encode_scan(path: str) -> str:
    return base64.b64encode(Path(path).read_bytes()).decode("ascii")
```

2. Multi-page forms are grouped into smaller requests. The request size limit on this platform is lower than the Claude API's, so the earlier grouping cannot be assumed to fit.

*What did not change.* The choice of model stays the same, since all Claude models remain available for vision on the Google managed offering.

*Deliberately left out.* A teammate suggested rejecting scans above 5 MB. That per-image limit, measured on base64-encoded data, is noted only for Amazon Bedrock and Amazon Bedrock (bedrock-runtime). The condition that the Google managed offering shares with those two, besides base64-only sources, is a lower total request size. The 5 MB rule belongs in a future Bedrock port.

*Follow-up.* Extraction quality is outside this change. Pulling content out of forms is a typical use of Claude's vision, along with interpreting charts, and the cookbook's multimodal recipe gathers tips and best-practice techniques for both: https://platform.claude.com/cookbook/multimodal-getting-started-with-vision